**How do I tell whether our organization has Enterprise Frontier Safeguards?**

*Before I build an S3 bucket for customer-owned storage, I'd like to know that we can use it at all. Nobody here remembers whether we were given EFS. Is there a quick check?*

Open the Programs page in the Claude Console at https://platform.claude.com/settings/programs. An organization with access to Enterprise Frontier Safeguards (EFS) sees it listed there with a **Configure** button. Checking first makes sense, because access to EFS, which is in beta, is a prerequisite for customer-owned storage. That feature keeps a workspace's Sealed Safety Data in a bucket in your own cloud account, and it can't be set up without EFS access.